A developer whose AI agent is written in Python or TypeScript on LangGraph, LangChain, OpenAI or CrewAI can have MLflow tracing added automatically from Claude Code. Those four frameworks are named examples, and the Claude marketplace listing indicates that more are covered. This automatic tracing instrumentation comes from the MLflow Skills plugin, which depends on MLflow 3.8+.